# Design Note: Why the Claude Cookbook Zoom Tool Works the Way It Does

**Problem.** Claude models see images in 28×28-pixel patches within a fixed image budget. An image over the model's edge limit or visual-token limit is scaled down automatically, and fine detail shrinks with it. The Claude Cookbook zoom tool, written in Python and demonstrated with claude-fable-5, lets the model ask for a magnified view of one region.

**Decision 1: crop from the original.** Each call maps the requested coordinates onto the full-resolution original, cuts the region out of it, enlarges the crop as far as the budget allows and returns it. The original may be larger than the copy the model was shown, so cropping from it gives the zoom every pixel the image has.

**Decision 2: one sizing function, two jobs.** `resized_size()`, which computes the size Claude resizes an image to, runs before upload so that zoom coordinates map 1:1 onto the image shown. It runs again during a zoom to choose the enlargement target:

```python
def zoom_size(width: int, height: int) -> tuple[int, int]:
    return resized_size(width * 10_000, height * 10_000)
```

Multiplying the crop's dimensions pushes them far past the limits, and the function comes back down to the largest aspect-preserving size that fits. A crop drawn at that size gives each element inside it as many patches as possible.

**Decision 3: JPEG for crops.** Tool results stay in the conversation and add up. A few full-budget PNG crops of a detailed chart can exceed the Claude API's 32 MB request size limit, so zoomed crops go back as JPEG.